Aisha builds tools for a podcast studio that records interviews over Zoom. Her Node service already holds a session ID for a meeting's live media, and she needs to know what address to open and how to identify herself.

The quick-overview code for RTMS (bot-based real-time media and events) in the Zoom plugin's guide "Retrieve Meeting Details and Subscribe to Events" uses the Node `ws` package to open a WebSocket to `wss://rtms.zoom.us/ws`. It sends two headers: `Authorization` with a Bearer access token, and `X-Zoom-Session-ID` with the session ID from the `meeting.rtms_started` webhook.

```javascript
const WebSocket = require('ws');

const ws = new WebSocket('wss://rtms.zoom.us/ws', {
  headers: {
    'Authorization': `Bearer ${token}`,
    'X-Zoom-Session-ID': sessionID
  }
});
```

Here `token` comes from `await getAccessToken()`. The guide calls this a quick overview and points to `rtms/examples/rtms-bot.md` for the comprehensive implementation.